An engineer running an insurance-claims agent on Opus wants a smaller bill but fears wrong verdicts. The Claude Cookbook notebook "Cost Optimization on the Claude API" (August 9, 2026) tested this trade with a ten-claim adjudication eval, sweeping its Opus, Sonnet and Haiku models and, for Opus and Sonnet, the effort setting.

The Pareto-optimal configuration, meaning no cheaper setup scored as well on average, was "sonnet · medium · cached": Sonnet at medium effort with prompt caching. It passed 10/10 claims in both trials, at $500 and $494 per 10k tasks. The uncached Opus baseline at high effort also passed 10/10 but cost $2,906. Sonnet at low effort scored 9/10 and 8/10, and cached Haiku scored 7/10 and 4/10. These figures belong to that eval, so the engineer should run the same sweep on his own claims.